**Do I need to base64 binary files before giving them to `ant`?**

*My curl scripts run every binary through `base64` first. I assume Anthropic's `ant` CLI needs the same step?*

You can drop that step. The `ant` CLI supports `@file` references: in a stdin body or a structured flag value, a string such as `"@./scan.pdf"` is replaced by the contents of the named file. When the file is binary, `ant` base64-encodes it automatically.

If you want to choose the handling yourself, two prefixes force it. A reference that starts with `@file://` loads the file as text, and one that starts with `@data://` loads it as base64. A plain `@` leaves the choice to `ant`.